**Q: I diffed two non-major releases of `anthropic-ai/sdk` and some type annotations in the comments changed. Doesn't that violate semantic versioning?**

Not under this package's policy. The Anthropic PHP SDK follows SemVer (semantic versioning) conventions, and it states how it classifies this kind of edit: improvements to the PHPDoc type definitions count as non-breaking changes. PHPDoc types are the annotations written in doc comments, and they are non-runtime, meaning they describe types without being part of the code that executes.

An improved PHPDoc definition therefore doesn't have to wait for a new major version of the SDK, and seeing one in a non-major release is consistent with how the package is versioned. If you have tooling that depends on those annotations, keep in mind that they can be refined without a major bump.